$500 is the most that a team can receive in included Claude API credits for a month. The limit applies to one shared balance, because the credits from every seat are pooled together. This cap and this pooling belong to the monthly API credits on Claude Team plans, where usage is never charged to the Claude plan.